**Rows times columns against the host cap**

Tabular data in an MCP tool result grows with both the number of rows and the number of columns, and their product can carry the result past the text limit that the host application enforces. In practice this shows up as an MCP app, a server with an in-chat UI widget, that handles a single query fine and then fails on a request for "all of X". The `build-mcp-app` skill's payload-budgeting reference, in the mcp-server-dev plugin of anthropics/claude-plugins-official, names that crossing as the likely cause of this pattern.